Writing the request builder for a subtitle-polishing service, a developer needs two inputs for each job: which film studio it is for, and whose account covers it. He wonders whether one setting handles both.

Linked billing, in beta on the Claude API as part of Claude Platform OAuth, splits them. Requests go out as the operator service account, the app's non-human account in the developer's organization. The `anthropic-user-profile-id` header names the studio's user profile, the developer's record for that customer. The body picks the payer:

| Request body | Payer |
| --- | --- |
| `billing_policy` sets `bill_to` to `user_profile` | The studio |
| `billing_policy` sets `bill_to` to `self` | The developer |
| No `billing_policy` | The developer |

Naming the studio in the header doesn't charge it on its own. Any request that includes `billing_policy` needs the beta header `user-profiles-billing-2026-10-01`.